Omar runs the web systems for a community college. Instructors upload handouts as Word files, and students would rather download PDFs. Separately, the registrar exports csv files that colleagues want as Excel workbooks. He would like one automated route for both.

The ONLYOFFICE Docs Conversion API converts a document from one format to another, and both of his cases are examples the skill description gives:

```
docx -> pdf
csv -> xlsx
```

A conversion is requested with a POST, and that request can be synchronous or asynchronous.

For help writing the calls, Omar can use `web-converter`, a skill in the ONLYOFFICE Developer Tools plugin listed in the Claude marketplace. It gives guidance for calling the Conversion API in v8.2.0 and later. Because his files already exist, he needs conversion and not the plugin's `web-builder` skill, which is about generating files from a builder script.